"It compiles, but does it behave the same, even when it fails?" A QA engineer asks this about a config parser her team is rewriting in another language, and she wants an example of a strong result.

The run notes of the Claude Code Migration Kit report one for Run 1 (2026-06-10), which ported toml 0.10.2 from Python to TypeScript. The full port was clean under strict tsc, the TypeScript compiler, and passed smoke and round-trip tests. A 12-scenario parity referee, which compared the port with the live Python original, scored 12/12 byte-identical after JSON normalization. The match included error messages with line/column positions. It also included one bug-for-bug fidelity check: both implementations emit the same defective output for embedded control characters, following the kit's BUG(port) rule of reproducing and marking upstream defects.